**`fallbackState` left unset**

`fallbackState` is the request option through which TypeScript and PHP code passes a `BetaFallbackState` to Claude's client-side refusal fallback middleware (beta), and the other SDKs have their own equivalents. The state remembers which fallback entry took over. When none is supplied in any SDK, each request starts at the model that you requested. Python, TypeScript, C#, Java, PHP, and Ruby log one warning in that situation, while Go logs none.